**Timeout handling for the bash tool**

Timeout handling is what an application does when a command requested through Claude's bash tool passes its deadline. It has three parts. First, the application stops the shell along with everything the command started. Second, it restarts the session, meaning the persistent bash process in which commands run. Third, it sends the timeout message to Claude over the Claude API as a `tool_result` block with `is_error` set to `true`, so the tool call is marked as failed.